Most Anthropic-provided tools on the Claude API work without any beta header, so the exceptions are few enough to memorize. The header `computer-use-2025-01-24` pairs with `computer_20250124`, and `computer-use-2025-11-24` pairs with `computer_20251124`; both are earlier computer use versions. An `mcp-client-*` value accepted by your platform goes with the MCP connector, `mcp_toolset`. The last exception is `advisor-tool-2026-03-01`, which accompanies the advisor tool, `advisor_20260301`.